**Q: We had Skills and Artifacts enabled before applying the unified HIPAA configuration, so I can skip those when setting up Claude Science, yes?**

Check them again, because applying the configuration can turn both off. For Claude Science (beta) in a HIPAA organization, an Owner confirms that **Skills** is on in **Organization settings**. **Artifacts** needs to be on as well if members want interactive viewers, comments and the LaTeX editor.

Should either one be off, review what your Business Associate Agreement (BAA) covers before turning it on. Claude Science itself is not HIPAA eligible and isn't covered under the BAA, so protected health information has to stay out of it.